**`require_host_approval` and `approval_surface`**

`require_host_approval` and `approval_surface` are carried in the config of a merchant agent scaffolded by `/scaffold-commerce-agent` (commerce-builder plugin, anthropics/commerce-agents). The decision record, the plan that the command writes into the project's `CLAUDE.md`, states who enforces approval. When host approval is used, host code sets the approval mark, in the way the reference's `change_action` does. With or without host approval, the platform write is performed by `apply_change` in the backend.